**Q: One prompt, many inputs, run concurrently in Python. Example?**

The `parallel` function from the Claude Cookbook's "Basic workflows" notebook (December 2024) does exactly that with a thread pool:

```python
from concurrent.futures import ThreadPoolExecutor

from util import llm_call

def parallel(prompt: str, inputs: list[str], n_workers: int = 3) -> list[str]:
    with ThreadPoolExecutor(max_workers=n_workers) as executor:
        futures = [executor.submit(llm_call, f"{prompt}\nInput: {x}") for x in inputs]
        return [f.result() for f in futures]
```

Each item in `inputs` is attached to the shared prompt and submitted as its own call to `llm_call`, the notebook's helper for querying the LLM. You get back a list of strings. The worker count defaults to 3, and you change it by passing `n_workers`. The notebook offers this as a concept demo, not as production code.